To get an answer from a finetuned Claude model hosted with Provisioned Throughput on Amazon Bedrock, Python code identifies the model by its Provisioned Throughput ARN and passes that ARN as `modelId`, along with a JSON string in `body`. The Claude Cookbook's August 2024 Claude 3 Haiku tutorial makes this call through the `bedrock-runtime` client in `boto3`, using the `invoke_model` method, then pulls the text from the first content item:

```python
response = bedrock_runtime.invoke_model(modelId=provisioned_throughput_arn, body=body)
text = json.loads(response["body"].read().decode("utf-8"))["content"][0]["text"]
```